Map, dictionary, and record types list no keys, and the Claude SDKs treat them in two different ways in a structured outputs schema. The Java and Ruby SDKs raise an error. The Python SDK (for `dict`) and the TypeScript SDK (for `z.record()`) send the field as an object with empty `properties`. The API accepts that object, but Claude can only return `{}` for it. Some structured outputs rules differ on Claude 5.5 and earlier models.